**`threads.events.list` and `threads.events.stream` side by side (Python SDK)**

`client.beta.sessions.threads.events` offers two readers for a Claude Managed Agents (beta) session thread in the Python SDK. `list` iterates over all past events, each with a `type` and a `processed_at`. `stream` is a context manager that yields live events. Their arguments match: the thread ID goes first, positionally, and `session_id` is a keyword.

```python
for event in client.beta.sessions.threads.events.list(
    thread.id,
    session_id=session.id,
):
    print(f"[{event.type}] {event.processed_at}")

with client.beta.sessions.threads.events.stream(
    thread.id,
    session_id=session.id,
) as stream:
    for event in stream:
        print(event.type)
```